**How to Configure the PayPal Plugin for Claude and Look Up Sandbox Details**

Five slash commands come with the PayPal plugin for Claude: `/doctor`, `/explain-error`, `/sandbox`, `/setup` and `/test-accounts`. Three of them cover configuration and sandbox information, and one possible order for using them is shown here. The plugin's connector, PayPal Sandbox, connects to mcp.sandbox.paypal.com.

**1. Configure the plugin.**

```
/setup
```

This command does three things. It verifies credentials, it tests the connection to the MCP (Model Context Protocol) server, and it shows which environment is active.

**2. Review the sandbox resources.**

```
/sandbox
```

Running this shows PayPal sandbox setup, credentials and developer dashboard resources.

**3. Look up accounts for testing.**

```
/test-accounts
```

The output covers PayPal sandbox test accounts together with testing tips for specific scenarios.

Credentials appear in the descriptions of two of these commands, with different verbs. `/setup` verifies credentials as part of configuring the plugin, while `/sandbox` shows them alongside sandbox setup and dashboard resources.

The two sandbox commands also divide their subject. A question about how the sandbox is set up or about developer dashboard resources belongs to `/sandbox`. A question about test accounts, or about tips for a particular testing scenario, belongs to `/test-accounts`.